Attaching a key under customer-managed encryption keys (CMEK) binds an AWS KMS key to a workspace on Claude Platform on AWS permanently. The action can't be undone. After the attachment, you can't remove the key from the workspace, and you can't replace it with a different key. Check the selected workspace and key on the Claude Console's Data retention page before clicking **Confirm**.